Suppose a company uses Claude Code in one organization whose retention arrangement with Anthropic is already in place, then adds a second organization under the same account. The second one is not covered automatically, and the Anthropic account team must switch coverage on for it as a separate step. This follows from the per-organization basis on which zero data retention (ZDR) is enabled.